**Telling built-in RBAC Roles from custom ones**

Sorting RBAC (role-based access control) Roles into built-in and custom should not be done by elimination. More values of `type` may be added, so a role that is not `built_in` cannot be assumed to be `custom`. The Anthropic Terraform provider (public beta) reports the distinction through the nested attributes `items.source.built_in` and `items.source.custom`. Both sit under the `source` attribute of each item that the `anthropic_beta_rbac_roles` data source returns.